**Viewing `allowed_fallback_models` on a model**

`allowed_fallback_models` is the list of models that a given Claude model may fall back to under server-side fallback, the Claude API beta that retries refused requests elsewhere. To read it, retrieve the model and send the `server-side-fallback` beta (such as `server-side-fallback-2026-07-01`) with that call:

```text
GET /v1/models/{model}
```

A `fallbacks` entry that names a model outside this list gets a 400 `invalid_request_error`. So does an entry that names the requested model itself or a model you can't access.